Where y=0 lies on a PDF page depends on which form workflow Claude is following. It is the bottom of the page for a fillable form, in the `rect` bounding boxes that `extract_form_field_info.py` reports as [left, bottom, right, top]. It is the top of the page, with y growing downward, for a non-fillable form handled through Approach A (Structure-Based Coordinates) and form_structure.json. Both conventions appear in FORMS.md, in the pdf skill of the anthropics/skills GitHub repository.